**Which advisor models can I pair with Haiku 4.5 or Sonnet 4.6?**

*I'm new to the Claude API's advisor tool. My requests run on `claude-haiku-4-5`, some on `claude-sonnet-4-6`. What can I put in as the smarter model they consult?*

In the advisor tool (beta), the request's top-level `model` is the executor and the `model` inside the tool definition is the advisor. Both of your executors share one list of valid advisors:

- `claude-mythos-5-2`, `claude-fable-5-2`, `claude-mythos-5-1`, `claude-fable-5-1`, `claude-mythos-5`, `claude-fable-5`
- `claude-opus-5-6`, `claude-opus-5-5`, `claude-opus-5`, `claude-opus-4-8`, `claude-opus-4-7`, `claude-opus-4-6`
- `claude-sonnet-5-6`, `claude-sonnet-5-5`, `claude-sonnet-5`, `claude-sonnet-4-6`
- `claude-haiku-5-5`

Note that `claude-haiku-4-5` is absent as an advisor. An invalid pairing returns `400 invalid_request_error`. A valid definition for either executor:

```json
{
  "type": "advisor_20260301",
  "name": "advisor",
  "model": "claude-opus-4-6"
}
```